Tomás, a junior developer at a logistics firm, is setting up a Node.js server to receive Zoom events. He wonders where the secret token and port number should live, and what happens if a teammate starts the server without the secret.

The Express.js webhook server example in the partner-built Zoom plugin keeps its configuration in a `.env` file with three variables:

```bash
# .env
ZOOM_WEBHOOK_SECRET=your_webhook_secret_token_here
PORT=3000
NODE_ENV=production
```

The server loads that file with dotenv and throws an error at startup if the secret is missing:

```javascript
require('dotenv').config();

const WEBHOOK_SECRET_TOKEN = process.env.ZOOM_WEBHOOK_SECRET;

if (!WEBHOOK_SECRET_TOKEN) {
  throw new Error('ZOOM_WEBHOOK_SECRET environment variable is required');
}
```

The example uses this secret both to answer Zoom's endpoint validation challenge and to verify request signatures. With the check in place, Tomás's teammate sees the error immediately when `ZOOM_WEBHOOK_SECRET` is unset.